**Q: Are environments a security boundary in self-hosted Claude Managed Agents?**

No. Each self-hosted Claude Managed Agents deployment serves one tenant at one trust level, and environments inside a deployment don't keep trust levels apart. The server API key reaches every environment. Every caller who has a role can run sessions in every environment, and those sessions get whatever network and files that environment's workers can reach.

Suppose one environment's workers can reach an internal system meant for only a few people. Any caller with a role in that deployment can start a session there. To separate trust levels, give each one its own deployment, with its own database, server API key, and workers.